December 16 is the date when access ends for one of Anthropic's standalone desktop apps, with Enterprise customers having until January 8. The app in question is Claude Science, and the cutoff marks a relocation rather than a discontinuation, since the product continues inside Claude. Projects made in the app are kept, not deleted, yet nothing transfers automatically, so each user has to act to bring their work over.